# How to list who asked for a directory connector

These steps make a first call to List Connector Request Requesters, a Claude API endpoint that returns the members who requested one connector from the connector directory. The endpoint belongs to the beta Connectors API, so your organization must be a Claude Enterprise organization without HIPAA readiness enabled. Claude Platform (Claude Console) organizations have no access.

**1. Pick a credential.** Use an Admin API key that has either the `read:connectors` or the `read:org_audit` scope. A Compliance Access Key with `read:compliance_org_data` also works, but that scope is accepted only while the Compliance API is enabled.

**2. Find the connector's ID.** The path needs the ID of the connector's directory listing, prefixed `mcpd_`. You can copy it from `directory_connector.id` on a Connector Request or a Connector Request Block. Store it in `DIRECTORY_CONNECTOR_ID`.

**3. Send the request with the beta header.**

```bash
curl https://api.anthropic.com/v1/organizations/connector_requests/$DIRECTORY_CONNECTOR_ID/requesters \
    -H 'anthropic-version: 2026-10-21' \
    -H 'anthropic-beta: ce-connectors-2026-09-16' \
    -H "Authorization: Bearer $ANTHROPIC_API_KEY"
```

The `anthropic-beta: ce-connectors-2026-09-16` header is required on every call. Leaving it out produces a `404` that looks exactly like the response for an endpoint that does not exist.

**4. Fetch further pages.** The default page size is 20 entries. Set the `limit` query parameter to any number from 1 to 100 to change it. The response includes `next_page`, which is a string or null. When it is a string, send it unchanged as the `page` query parameter of the next request; the cursor is opaque, so you pass it along without interpreting it.